**Hi! First project here. Is there a way to pay extra so that Claude Mythos 5.2 writes its responses quicker?**

Yes, the feature is called fast mode. Anthropic launched it for Claude Mythos 5.2 and Claude Fable 5.2 on November 9, 2026, the day that the two models came out. It applied to Messages API requests and delivered output up to 2.5x faster, billed at premium pricing. Read 2.5x as an upper bound.

Fast mode was listed for the Claude API, Claude Models on Google Cloud (Anthropic managed), Claude Models on Google Cloud (Google managed), and Microsoft Foundry as a separate deployment. Claude Mythos 5.2 itself was limited to organizations verified through Anthropic's verification programs, so check that you qualify first.